The browser use tool on Claude Platform is the closer fit when a task stays inside webpages. Its member tools, the individual tools that make it up, read the page itself and act on it, and no full desktop environment is required. The computer use tool differs in that it gives Claude screenshot, mouse, and keyboard control of a desktop.